While writing automation for a hospital supplier's cloud team, a backend developer needs to change an existing token issuer in the company's Claude API organization and is unsure which HTTP method to use. The Update Federation Issuer endpoint takes a `POST`, sent to the path that ends in the issuer's ID:

```
POST /v1/organizations/federation_issuers/{federation_issuer_id}
```

This is the same path that a `GET` uses to retrieve one federation issuer, so the method decides whether the call reads or updates. A `POST` without the ID is a different operation, which creates a new issuer. The update call requires an OAuth access token with the `org:admin` scope, available from `ant auth login --scope org:admin` or from a workload identity federation rule. Admin API keys are not accepted.